Two tries at one eval case produce two grades, two transcripts and two sets of token usage, and a developer needs to know which set the results file keeps. The extra try also has to be visible in the cost figures, never folded away unnoticed. Settling both points for a retrying runner is part of confirming the eval at the start of `/claude-api hillclimb`, the loop that improves a Claude-powered app.